**Q: We get plenty of site visits and contact-form entries, but honestly nobody on our team has time to dig through them. Does the Ploy plugin for Claude help with finding leads?**

According to its Claude marketplace listing, it does. Ploy, an AI marketing platform, lets you review identified visitors to your website and the form submissions it receives in order to find new leads. The plugin's tool list includes `ploy_visitors` and `ploy_form_submissions`. The listing also says you can run marketing workflows with Ploy using your connected tools and business data. Both capabilities are as the listing states them, and you need to connect your Ploy account to get started.